Zoom event subscriptions are capped at 10 per application, with no limit on events per subscription, according to the Zoom plugin's rate-limits reference in Anthropic's knowledge-work-plugins repository. The event subscription API falls in the Heavy rate-limit category. Over WebSocket, only 1 subscription connection is allowed at a time, and opening a new connection closes the previous one.